Controlling an agent's network access, managing the credentials it uses, and hardening its isolation are three jobs facing anyone who hosts a Claude Agent SDK application. A container shared by several tenants shows why: settings and `CLAUDE.md` memory files read from the filesystem by default can leak one tenant's context into another tenant's session. Anthropic groups network controls, credential management, and isolation hardening for the Agent SDK under the name secure deployment.